A technical writer has been handed a finished tool server and one week to write its manual. The engineers gave him a list of tool names and nothing more, so he needs to know what a complete manual contains.

For an MCP server, the mcp-builder skill (anthropics/skills repository) sets out five documentation requirements in its best practices reference. The documentation should clearly cover all tools and capabilities. It should include working examples, at least 3 per major feature. It should document security considerations, and specify required permissions and access levels. Finally, it should document rate limits and performance characteristics.

He turns these into questions for the engineers: what each tool does, which permissions and access levels it needs, what rate limits and performance characteristics apply, and what security considerations exist. Then he counts the major features and plans three or more working examples for each.